**Worked example: one agent wallet, three requests**

Consider a user who has the Circle Skills plugin from the Claude marketplace and a Circle agent wallet. The user wants sports stats from a paid API and wants to pay in the stablecoin USDC. Three requests come up, and each one matches the description of a different skill.

*Request 1: "I have USD and want USDC in my agent wallet."* This matches fund-agent-wallet, the skill that adds USDC to a Circle agent wallet using the `circle` CLI, a command-line tool. Buying USDC with USD is the fiat on-ramp, which is one of the two top-level paths the skill covers. The user might ask whether ETH is needed too. According to the skill's description it is not, because payments are gas-abstracted and can be made with USDC only.

*Request 2: "What limits does this wallet have right now?"* Inspecting current limits is the purpose of agent-wallet-policy. It also works through the `circle` CLI, and it views the wallet's spending policy. The policy is shown as USDC caps at four levels: per transaction, daily, weekly and monthly.

*Request 3: "Get me the stats from that paid API."* Here the match is pay-via-agent-wallet. Its description says to use it when a user wants to call a paid API, look something up online, search for data, or get prices, odds or stats. It also applies when the user wants any paid service with automatic USDC payment.